**Editing rules on the Word path of `k12-lesson-differentiation`**

The `k12-lesson-differentiation` skill instructs Claude, on the Word path where a bundled renderer produces the documents, never to write layout code and never to edit a generated document directly. Every change goes into `differentiation.json` and is re-rendered, which the skill describes as instant. Claude is also told not to open, cat, head or grep the renderer scripts, meaning everything in `scripts/`, because `rendering/docx.md` fully specifies their behavior.